**Two sessions overwriting each other's edits**

A freelance web developer named Dele has two Claude Code sessions open in the same project folder, one building a login flow and the other fixing a billing bug. Both touch a shared file, and the changes get tangled.

Separate pieces of work running at once should each have their own checkout, so that the edits can't collide. Claude Code offers this through worktrees, which are fresh checkouts of the repository. From the shell, Dele starts the login session in a new worktree:

```bash
claude -w feature-auth
```

In the desktop app, turning on the **Worktree** option does the same thing. Each Anthropic-hosted cloud session gets its own checkout as well. Dele should expect a new worktree to lack gitignored files such as `.env`, and its dependencies won't be installed yet.